**"Send what the caller passed" and "Let the API validate"**

"Send what the caller passed" and "Let the API validate" are two request rules in CLAUDE.md, the contributor guide of Anthropic's anthropic-sdk-rust repository. The first forbids hoisting, merging, reordering, defaulting or dropping parts of a request the caller built. The second leaves media types, lengths and formats to the API, which rejects what it doesn't support. A client-side check is for something the API never sees, such as the size of a local file. A cap that the client needs for its own safety must be configurable.